Price, home type, commute time, schools, pets and amenities are the filters available for narrowing a property search through one plugin in the Claude marketplace. A renter with a pet and a price limit, for instance, could filter on both. The pool being searched is described as millions of homes and rentals in the U.S. These claims come from the marketplace listing for the Zillow plugin for Claude.